A foundation's grant officer will soon review the job-training program that Dele coordinates. He had planned to reuse the upbeat brochure charts made for a fundraising gala, but he is unsure they answer what a reviewer asks.

They target a different reader. When Claude builds program data visualizations for grant officers, the content to emphasize is evaluation data and sustainability metrics, because that is what grant officers need. Impact narratives and return on investment are the priorities of major donors.

Dele uploads his program statistics to Claude as an XLSX file, including quarters, program names and the measurements he tracks. He states that a grant officer is the primary audience and asks for charts that foreground evaluation data and sustainability metrics. Since he wants a working Excel dashboard, he first confirms that code execution and file creation is enabled in settings.